A music teacher plugs in a USB microphone halfway through a lesson, and the settings menu in Chloe's web app still lists only the laptop's built-in one. The menu was filled once and never refreshed. The Zoom Video SDK for Web fires `device-change` when a device is plugged in or removed. In the event-handling example from the Zoom plugin for Claude, the handler takes no payload. It asks the `stream` object again for the current cameras, microphones and speakers:

```javascript
client.on('device-change', () => {
  console.log('Device list changed');
  // Refresh device lists
  updateCameraList(stream.getCameraList());
  updateMicList(stream.getMicList());
  updateSpeakerList(stream.getSpeakerList());
});
```

All three lists are fetched on each change, through `stream.getCameraList()`, `stream.getMicList()` and `stream.getSpeakerList()`, and each result goes to the function that updates the matching list in Chloe's menu.